Every safety check fails the moment it starts. A developer at an online travel agency, running itinerary-planning agents on self-hosted Claude Managed Agents, can open the **Risk detection** page without trouble, yet no run ever gets anywhere.

The first thing to look at is the server setting `inference.provider`. When its value is `gateway`, the page still appears, but each check fails immediately. Risk detection, which reviews agent sessions and flags risky ones, needs the provider to be the Claude API, Amazon Bedrock, Claude Models on Google Cloud (Google managed), or Microsoft Foundry.

Three other setups rule out the feature as well. It isn't available when:

- you use your own authorization service,
- the server is set up for several tenants, or
- the server is set up to reject calls with no workspace.